**Has AI already shortened the time it takes to get up to speed on an unfamiliar codebase, or is that still a prediction?**

Anthropic's 2026 Agentic Coding Trends Report treats it as partly under way and partly still ahead. It says that in 2025 the traditional timeline for onboarding to a new codebase or project began to collapse from weeks to hours. The forward-looking part concerns organizations: Anthropic anticipates that in 2026 they will learn how to use this capability to its fullest, changing how companies think about talent deployment and project resourcing. The report calls this shift an "onboarding revolution."